A cruise line's deployment script hard-codes the names and IDs of its Claude Enterprise reporting categories, and it goes stale whenever an organization owner creates another one. The developer would rather fetch them at startup.

Those categories are tag keys in project tags, a beta feature. The Anthropic Python SDK lists them:

```python
import anthropic

client = anthropic.Anthropic()

for tag_key in client.beta.organization.apps.project_tag_keys.list():
    print(f"{tag_key.key}: {tag_key.id}")
```

The call returns the organization's active tag keys, newest first, and the loop reads each name (`tag_key.key`, such as `cost_code`) and ID (`tag_key.id`). The client picks up the Enterprise Admin API key from the `ANTHROPIC_API_KEY` environment variable, and that key needs the `read:project_tags` scope. The latest SDK version is required, and it sends the `ce-project-tags-2026-10-09` beta header itself.